**Q: We call the Claude API from Go with raw HTTP requests. I was told linking API spans to our OpenTelemetry traces only works through the Anthropic SDK. Do we have to migrate?**

You don't. With raw HTTP, or with some client other than the Anthropic SDK, you write the active span's trace context into the request headers yourself. The OpenTelemetry `propagation` package does this in one line, run before you send the request:

```go
propagation.TraceContext{}.Inject(ctx, propagation.HeaderCarrier(req.Header))
```

In that call, `ctx` is the context holding your active span, `req` is the outgoing request to the Claude API, and `HeaderCarrier` wraps its headers so that `Inject` can write to them. This is what connects the API spans to your trace. Import the package from `go.opentelemetry.io/otel/propagation`.